**Q: Code review flagged my line `response = client.messages.with_streaming_response.create(...)` and said only "needs a context manager." Is the reviewer being picky about style?**

Your reviewer is right, and it isn't a matter of style. The Anthropic Python SDK requires a context manager around `.with_streaming_response`, the property for streaming an HTTP response body yourself, so that the response is reliably closed. On the synchronous client, rewrite the assignment as a `with` statement:

```python
from anthropic import Anthropic

client = Anthropic()
with client.messages.with_streaming_response.create(
    max_tokens=1024,
    messages=[{"role": "user", "content": "Write a haiku"}],
    model="claude-opus-5-6",
) as response:
    print(response.headers.get("request-id"))
```

Headers are readable inside the block, as the `request-id` line shows. If the code later moves to the async client, `AsyncAnthropic`, change `with` to `async with`.